**Q: If I switch on the desktop extension allowlist for our Team plan, will the extensions people already use stop working?**

Not the ones you have approved. A desktop extension is a local MCP server that a member installs in Claude Desktop, and the allowlist, available on Team and Enterprise plans, is the set of extensions your organization permits. Once the allowlist is on, Claude Desktop compares each member's installed extensions against it. An extension keeps working if it is on your list and was installed from the directory, and that holds while Claude Desktop can check it with claude.ai. Anything off the list, or installed from an `.mcpb` file, gets turned off. Build the list before you enable it so members keep what they need.